**Q: I'm new to Claude Code and a bit worried about getting buried. If I say "recommend automations for this project", do I get a giant list of everything that could apply?**

The claude-automation-recommender skill in the claude-code-setup plugin instructs Claude to keep the report short. Phase 3 of its workflow, the output step, calls for only 1-2 recommendations per category, chosen as the most valuable for your specific codebase, and irrelevant categories are skipped. The report template opens with a codebase profile listing the type (language or runtime), framework and key libraries. Each recommendation then has a "Why" line with a specific reason. The template closes with two offers: more recommendations for any category, such as "show me more MCP server options", and help implementing the suggestions.